**If I clear my chats in Claude for Word, is everything gone?**

Only the copy in your browser is gone. The Claude for Microsoft 365 add-ins (Word, Excel, PowerPoint, and Outlook) store chat history locally in the browser, and you can clear it from Settings whenever you like. Doing so doesn't delete the messages or attached files that Anthropic keeps, because the add-ins also send your conversations to Anthropic. On Anthropic's backend, inputs and outputs are deleted within 30 days of receipt or generation, except in the cases laid out in the privacy article "How long do you store my organization's data?".